A developer of a real-estate listing writer has one helper function that builds the reasoning settings for every Claude API request. It always attaches a token budget and a display option. She adds a quick-draft mode with no up-front thinking and wonders whether she can change only the type and leave the rest in place.

She can't. When `thinking.type` is `"disabled"` or `"between_tools"`, the `thinking` object must hold `type` and nothing else. The fields `display`, `budget_tokens` and `block_binding` aren't allowed with either type, and sending one produces a 400 `invalid_request_error`. The helper should return a bare object for quick drafts.

For Claude Opus 5 or Claude Haiku 5.5, at `high` effort or lower:

```json
{"type": "disabled"}
```

For Claude Sonnet 5.5, also at `high` effort or lower:

```json
{"type": "between_tools"}
```